Yesterday Kenji set up a Claude-made vocabulary trainer as a desktop program on his Mac at home and his Windows PC at work. Today he can't remember where either one went.

Artifacts installed as apps, a Claude Desktop beta feature, open from several places. On macOS, the app is in the Claude Apps folder inside the Applications folder in his home folder, and it also appears in Spotlight and the Apps launcher. Right-clicking its icon and selecting Options > Keep in Dock keeps it in the Dock.

On Windows, it opens from the Claude Apps folder in the Start menu or from the desktop shortcut.

Inside Claude Desktop, he can select "Open installed app" on the artifact, or go to File > Apps, select the app, and select "Open." On Windows, File is under the menu button (☰). Kenji must be online and signed in to Claude Desktop.